A pinned agent version in Claude Managed Agents (beta) is a specific version of an agent that application code names when it creates a session. The pin does not follow updates. After `agents.update()` produces a new version under the same agent ID, the pinned value in the code has to be changed to that new version too. Until then, sessions created by that code run the older one.